`cc-plugin-diff` is a built-in Claude Code mod, a plugin of event handlers that provides one of Claude Code's own features. It takes over the `/diff` command and draws its pane, and it is on in interactive terminal sessions. You can disable it in `/plugin`. Doing so doesn't remove `/diff`: Claude Code's built-in version of the command answers it instead.